DataHub's MCP server surfaces real SQL queries, and its Claude marketplace listing gives the reason as seeing how data is actually used. The server's tool list contains two SQL-related entries:

```
get_dataset_queries
draft_sql_for_tables
```

These sit among the other tools that AI agents gain when the DataHub plugin is added to Claude.